**I wrote a PreCompact hook that saves my chat history to a file before compaction. Later I asked Claude about the backup and it had no idea where it was. Bug?**

That is expected behavior in Claude Code. Most hooks do not have their output saved to the main context window unless the configuration explicitly returns it. A hook on the `PreCompact` event can write your chat history to another file, yet Claude will not know which file holds it. Some output does get through: when a hook blocks a call, its standard error is kept in context so that Claude can see why the call was denied.